`prefix_mismatch_behavior` sets what happens on Claude Fable 5.2 when thinking blocks are sent back after the `system` prompt, `tools` or earlier messages changed. The default, `"error"`, is the value to leave in production if a mismatch can only mean a bug in your code. Setting `"drop_block"`, with the `thinking-binding-controls-2026-08-01` beta header, drops the affected blocks and continues without that reasoning. Use it as a stopgap while fixing the edit, because dropping blocks can raise output tokens.